A QA automation product splits a test suite among worker agents, one per module, under a coordinator. Each worker's prompt says to ask the senior model when a failure is puzzling, yet no worker ever does. The coordinator cannot find that model among its agents either.

This is how the advisor works in Claude Managed Agents (beta). The advisor is a model configured in the `advisor` member of the `multiagent` block, and only the session's primary thread, where the coordinator runs, can consult it. It is not a roster agent, meaning one of the agents that the coordinator delegates to. It is invisible to the coordinator's `list_agents` tool, it is unreachable via `send_to_agent`, and roster agents cannot consult it.

The instruction should come out of the workers' prompts. A worker can send its question to the coordinator, and the coordinator is the one that can consult the advisor mid-turn.